Hoping to keep costs down, a developer of a recipe-scaling app picks a less capable model to give occasional guidance to his main agent. Saving the agent fails with a 400 before any session has started.

Claude Managed Agents (beta) checks the advisor, the model that the primary thread consults mid-turn, at the moment the agent is saved. Two conditions apply. The advisor model has to meet a minimum capability bar, and the agent's own model can't be more capable than its advisor, though equals can pair. His setup broke the second condition, and any invalid pairing returns a 400.

The valid pairs mirror the executor-advisor table for the Messages API advisor tool, where the executor is the model doing the work. One valid example is an agent on `claude-sonnet-5-6` with this member in its `multiagent` block:

```json
"advisor": {"type": "enabled", "model": "claude-opus-5-6"}
```